A build engineer supports colleagues on Windows and macOS and needs one script that stops Claude Code from editing lockfiles and secrets, whichever slash direction a path uses.

He saves this as `.claude/hooks/protect-files.sh`, for a `PreToolUse` hook (run before a tool call) matching `Edit|Write`:

```bash
#!/bin/bash
INPUT=$(cat)
FILE_PATH=$(echo "$INPUT" | jq -er '.tool_input.file_path // ""') || { echo "Blocked: can't read hook input" >&2; exit 2; }
FILE_PATH="${FILE_PATH//\\//}"
PROTECTED_PATTERNS=(".env" "package-lock.json" ".git/")

for pattern in "${PROTECTED_PATTERNS[@]}"; do
  if [[ "$FILE_PATH" == *"$pattern"* ]]; then
    echo "Blocked: $FILE_PATH matches protected pattern '$pattern'" >&2
    exit 2
  fi
done

exit 0
```

The script reads stdin and extracts the path with `jq`, exiting 2 if `jq` can't read the input. A missing `file_path` becomes an empty string and isn't blocked. Windows backslashes are normalized so the patterns match. A match prints to stderr and exits 2, blocking the edit; anything else exits 0. The script must be executable on macOS and Linux, and shell commands can still change these files.